Prompt caching has two data handling statuses on Claude Platform, and both read Eligible: zero data retention (ZDR) and HIPAA readiness. The ZDR status comes with a qualifier, which is that restrictions apply to Covered Models. The endpoint these statuses apply to is `/v1/messages`. Prompt caching itself is the feature that lets the API resume from a specific prefix of a prompt, turned on in the Messages API with `cache_control`.